**Model access in one AWS region may not be enough**

Kenji administers AWS for a small analytics firm. He was granted access to Claude models in the single region his team normally uses, and he plans to put a model ID beginning with `us.` in the GitHub workflow that runs Claude.

Running Claude Code GitHub Actions through Amazon Bedrock requires that access to Claude models has been granted, and Kenji's model ID adds a condition. A `us.` model ID is a cross-region inference profile, which has a region group. Such a profile needs access granted in every region of that group, so one region does not meet the prerequisite.

Before setting `use_bedrock: "true"` on the `anthropics/claude-code-action` step, Kenji gets Claude model access granted in each region belonging to the profile's group.